**A request that works on one network and fails on another (Python)**

Networks differ in how they treat quiet connections: some might close one after it has been idle for a while. A longer-running Claude API request from Python is exposed to this, because it can fail or time out before Anthropic's response reaches the application. Two habits address the risk in the Anthropic Python SDK. Do not pair a large `max_tokens` value with a non-streaming call, and for requests that will run long, consider the streaming Messages API instead.